**Tracking open comment periods on proposed rules**

Reviewing which comment periods are open on a notice of proposed rulemaking (NPRM), keeping a log of decisions and following the deadlines are all covered by one command in Claude for Legal: `/regulatory-legal:comments`. The agent it runs is named the NPRM Comment Tracker. Anthropic includes it in the `regulatory-legal` plugin of the anthropics/claude-for-legal repository on GitHub.